**I figured the toughest part of building Wondr Health's AI coach was the engineering. Was it?**

No. Anthropic's case study on Wondr Health names trust as the hardest problem in building Wonda, the Claude-powered coach for Wondr's weight management program, and it had to be won from two groups at once. End users had to be willing to trust Wonda in sensitive conversations. Wondr's own clinical team had to trust Wonda enough to put it in front of those users. Each front had its own answer: the persona and safety design addressed the users' trust, and the evaluation earned the trust of the clinical team.